**Claude Haiku 5.5 and thinking**

Claude Haiku 5.5 supports one form of extended thinking in the Claude API, which is adaptive thinking (`thinking: { type: "adaptive" }`). That mode is on by default for the model. The `budget_tokens` parameter, which older models use to set a thinking budget, is not accepted by Haiku 5.5, and a request that sends it returns a 400.